# Worked example: reporting a spend limit separately in a Rust CLI

Suppose a command-line tool written with the Claude API Rust SDK (`anthropic` crate) asks `claude-opus-5-6` one question and needs distinct messages for three failures: an enforced spend limit, a rate limit and a timeout.

A tempting shortcut is to format the error as a string and search it for words like "limit". The SDK's rule is the opposite: match the `CallError` variant and the API error's `kind()`, and leave the message text out of the decision.

The timeout has its own variant, `CallError::Timeout`. The rate limit is a `CallError::Api` whose `kind()` equals `ApiErrorKind::RateLimit`. The spend limit is a specific failure identified by a code, read with `error_code()`, which yields an `Option`.

```rust
use anthropic::types::messages::{MessageCreateParams, MessageParam};
use anthropic::{ApiErrorKind, CallError, Client};

#[tokio::main]
async fn main() -> anthropic::Result<()> {
    let client = Client::from_env()?;
    let params = MessageCreateParams::new(
        "claude-opus-5-6",
        [MessageParam::user("What is the capital of France?")],
        16000,
    );
    match client.messages().create(params).await {
        Ok(message) => println!("{}", message.text()),
        Err(CallError::Api(error))
            if error.error_code()
                == Some(&anthropic::error::ErrorCode::EnforcedSpendLimitReached) =>
        {
            eprintln!("Spend limit reached: {error}");
        }
        Err(CallError::Api(error)) if error.kind() == ApiErrorKind::RateLimit => {
            eprintln!("Rate limited: {error}");
        }
        Err(CallError::Timeout(error)) => eprintln!("Timed out: {error}"),
        Err(error) => return Err(error.into()),
    }
    Ok(())
}
```

Rust tries match arms from top to bottom, so the exact code check sits above the broader kind check. The closing arm hands every unrecognised error back through `error.into()`.